**Adding an example to match for Claude Cowork incident reviews**

"Add an example to match" is a way to improve an incident review draft in Claude Cowork. Take a past review you were proud of and drop it into the working folder, the folder Claude has access to for the incident's files. Claude then matches two things from it: the structure of that review and the apology tone your brand uses.